**Q: I'm building my first shopping agent on Claude. Should I write the product ranking logic inside the agent's search tool?**

No. In "A guide to the anatomy of effective commerce agents" (Anthropic, September 2, 2026), Ali Shazal and Matthew Koen advise that tools call the systems a company already runs rather than reimplement them. Those systems include search and ranking, the cart, the preferences and profile store, inventory, promotion and campaign engines, and sales analytics. Each encodes logic tuned over years and sees signals the model never will.

The tool boundary marks where that logic ends and the model's judgment begins. When the agent calls `search_products`, the results should come back already ranked. The agent then decides which results serve the user's goal, how many to show, and how to present them.